Wine number 14 ended up with the tasting note for wine number 9. The shop's developer had sent Claude a list of bottles in one large submission, then paired the replies with the original list by position.

The Message Batches API makes no promise about ordering. Results can come back in any order, and the second request's result may well appear before the first's. The reliable link is `custom_id`, the unique identifier attached to each request when the batch is created and repeated on its result. It must be 1 to 64 characters, using only alphanumeric characters, hyphens, and underscores.

Using a label per bottle, a Python SDK lookup replaces positional matching:

```python
import anthropic

client = anthropic.Anthropic()
by_id = {}
for result in client.messages.batches.results("msgbatch_01HkcTjaV5uDC8jWR4ZsDV8d"):
    by_id[result.custom_id] = result.result

print(by_id["wine-14"])
```